**`shutdownTimeout` in a Claude Code plugin's `lspServers` config**

`shutdownTimeout` sets how many milliseconds Claude Code waits for a plugin's language server to shut down gracefully. It is an optional field of a server config under `lspServers` and takes a positive integer. Once the timeout elapses, Claude Code terminates the server process. On Claude Code v2.1.333 or later, the default is `60000`. The config below shortens the wait to 5 seconds:

```json
"go": {
  "command": "gopls",
  "extensionToLanguage": { ".go": "go" },
  "shutdownTimeout": 5000
}
```